**Why a new scheduled task starts in Auto or Manual**

A newly created scheduled task (a saved prompt that runs on a schedule) in the Claude tab of Claude Desktop on third-party (3P) begins in either **Auto** or **Manual** permission mode. It begins in **Auto** when the app is version 19.56994.0 or later and the organization has set `autoModeEnabled` to `true`. That holds for tasks that users make on the **Scheduled** page and for tasks that Claude makes, apart from those that Claude makes in a project chat's thread, which get **Manual**. If `autoModeEnabled` is `false` or unset, new tasks get **Manual**.